**When to add vector-based retrieval to an agent**

Needing faster results or more variations is the only condition under which Anthropic, advising Claude Agent SDK developers on September 29, 2025, suggests going beyond agentic search, the recommended starting point in which Claude searches the file system with bash scripts. The alternative usually wins on speed, Anthropic says, while losing on accuracy, ease of maintenance and transparency. It splits context into chunks, embeds them as vectors and finds concepts by querying the vectors, and it is called semantic search.